`ZoomMtg.setLogLevel` is the call that the Zoom plugin's "SDK Logs & Troubleshooting" reference uses to turn on verbose logging in the Zoom Web SDK, passing it the string `'verbose'`. For the Video SDK on the web, the same reference shows a different route: a `debug: true` option given to `client.init`. The Zoom plugin is in Anthropic's knowledge-work-plugins repository.

```javascript
// Enable verbose logging
ZoomMtg.setLogLevel('verbose');

// Or for Video SDK
client.init('en-US', 'CDN', { debug: true });
```